Response streaming on the Claude API starts delivery of an answer while the model is still generating it. The application does not receive one finished block at the end. The opening text arrives first and the rest follows, so users watch the output appear in real time. This can significantly improve perceived responsiveness, meaning how quick the application feels to the person using it. Streaming is one of the techniques for addressing latency, the time a model takes to process a prompt and generate output.